# When does Claude ask? Design and Slides approvals in Manual mode (Claude Desktop on 3P)

In Claude Desktop on third-party (3P), the approvals for designs and slide decks in **Manual** mode depend on where the work happens. The rules below hold for version 19.56994.0 or later, which is also the version from which Claude can create and change designs and decks in runs of scheduled tasks.

| Where | Creating | Saving | Small changes |
|---|---|---|---|
| Chat, or scheduled run in the Claude tab | No approval | No approval | Not listed separately |
| Task | Asks | Asks before the task's first save of each item | No approval after the first save |
| Code session, 20.3155.0 or later | Asks | Asks before saving files to an item | No approval once Claude has saved that item in the session |

**Choose a chat** for the fewest prompts, because Claude creates and saves there without asking.

**Expect more prompts in a task** from version 20.24353.0. Claude then also asks at each later save of files to a design or deck, until the user chooses **Allow for this task**.

**In Code**, the user can answer the create and save approvals with **Always allow**. For saves, that choice also extends to files from the session's folders. Scheduled runs in Code follow the same approvals as Code sessions.

Some prompts remain in every row. Claude asks before certain changes, such as uploading an image or a font. Outside Code, it also asks before adding a file directly from one of the user's folders, unless the user's **Allow for this task** choice covers that file.